# Worked example: one Claude Managed Agents session, two repositories

A developer wants an agent to update a web app against a pinned version of a shared library. Each project lives in its own GitHub repository. Claude Managed Agents supports several repositories in a session, and each one gets a separate `github_repository` entry in `resources`.

```python
import os

session = client.beta.sessions.create(
    agent=agent.id,
    environment_id=env_id,
    resources=[
        {
            "type": "github_repository",
            "url": "https://github.com/owner/app",
            "authorization_token": os.environ["GITHUB_TOKEN"],
            "checkout": {"type": "branch", "name": "main"},
        },
        {
            "type": "github_repository",
            "url": "https://github.com/owner/lib",
            "authorization_token": os.environ["GITHUB_TOKEN"],
            "mount_path": "/workspace/shared-lib",
            "checkout": {"type": "commit", "sha": lib_sha},
        },
    ],
)
```

This Python call assumes that `agent`, `env_id` and `lib_sha` already hold the agent, an environment ID and a commit SHA.

The first entry sets no `mount_path`, so the default of `/workspace/<repo-name>` applies and the app lands in `/workspace/app`. The second entry overrides the location and is cloned to `/workspace/shared-lib`.

The two entries also show both forms of `checkout`. The app follows a named branch, while the library is fixed to one commit by its `sha`. Leaving `checkout` out would have given each repository's default branch.

Both clones happen during session initialization, ahead of any agent work, after which the agent can read, edit, commit and push with `git` in the `bash` tool. If either repository keeps skills in a root `.claude/skills` directory, mounting it loads them. That discovery runs once per session against the state checked out at start, and only in cloud sandboxes. For the library, it means the skills as they stood at `lib_sha`.